The Claude Code prompt library, a collection of prompts to copy into Claude Code, bases its entries on patterns from four published Anthropic resources:

- Common workflows, which has step-by-step guides for the core tasks
- Best practices, which covers prompting patterns and project setup
- "How Anthropic teams use Claude Code", which describes real workflows from engineering, product, design, and data teams
- The Scaling agentic coding guide, which is the enterprise adoption guide